**Q: Our developers open HTML files from remote machines in Claude Desktop. Can I stop scripts in those files from running without taking away web browsing?**

Set the managed setting `disableRemotePreviewScripts` to `true`. It turns off scripts in HTML files that users open in Desktop's SSH and WSL sessions, and it leaves external browsing on.

```json
{
  "disableRemotePreviewScripts": true
}
```

The value must be the JSON boolean `true`, because the string `"true"` is ignored. Placing the key on the remote side has no effect, since Desktop doesn't read it from the remote machine or the WSL distribution. The required version depends on the pane: Claude Desktop v5.1231.0 or later for the Browser pane, and v7.37095.0 or later for the file pane.